# The conditions a request must meet to carry a real secret

In self-hosted Claude Managed Agents, an environment variable credential gives an agent's sandbox a placeholder in place of a secret. The egress gateway, a proxy named `cma-egress`, substitutes the real value as requests leave. Several conditions have to hold, and each one fails in a recognizable way.

## The server must accept the credential

A self-hosted server applies rules of its own when a credential is created. A request that breaks one receives a `400` error, and the error names the offending field. This code comes from the server and concerns the credential's definition, not the agent's traffic.

## The program must find the gateway

Once the gateway is on, sandboxes have no other path to the internet. They learn where the gateway is from `HTTPS_PROXY` and related variables. A program that doesn't read those variables never connects to it. Maven and Gradle are Java tools of this kind, and they reach nothing from such a sandbox.

## The gateway must recognize the sandbox

On Kubernetes, pod addresses are how the gateway tells one sandbox from another, so they must reach it unchanged. Some network settings rewrite them, for example kube-proxy's `--masquerade-all` option. A `503` on every request probably points to such rewriting.

## The destination must be on the list

The gateway connects only to hosts in the server's `egress.allowed_hostnames` setting. It answers a request for any other host with a `403` error.

| Symptom | Where to look |
|---|---|
| `400` naming a field | The credential request |
| No access from Maven or Gradle | The program ignores proxy variables |
| `503` on all requests (Kubernetes) | Probably address rewriting in the cluster network |
| `403` from the gateway | The allowed host list |